Organizing alone has worn on Hana, a librarian who hosts technology evenings. She found a workshop format that fills the room, yet she has nobody to compare notes with, and she is curious how organizers in other cities run their Claude gatherings.

Anthropic's Claude Community Ambassadors program, for people who lead local Claude communities, includes a private Slack shared by fellow Ambassadors and the Anthropic team. Ambassadors use it to share what is working in their city and to help shape how the program grows. Joining it comes with acceptance: a new Ambassador signs the Ambassador Agreement, joins the private Slack and starts planning a first event. Were Hana accepted, she could post her workshop format there, where both other Ambassadors and Anthropic's team take part.